**Nothing recorded about the add-in**

Excel keeps stalling for a financial analyst who uses Claude for M365, the Claude add-in that works inside Office apps. Her Microsoft 365 administrator, Oren, wants Office's own view: did an add-in use too much processor time, or did it hit an error? He looks for last week's events and finds none.

The record he wants is the Office Telemetry Log. It can list add-in CPU and runtime error events, such as "Add-in used too much CPU" and "Add-in encountered runtime error".

The log records events only after the `EnableLogging` policy is turned on, and data collection is disabled in Office by default. That explains the missing history. Oren turns on `EnableLogging` now, so that the log is recording the next time the analyst has the problem. This record exists on Windows only.